**Porting note: moving a Claude lease summarizer out of Python**

Suppose a prototype that summarizes leases with the Claude API was written in Python, and production runs in another language. Two stages surround the model call and must be rebuilt: text preparation before it and parsing after it.

*Before the call.* The Python version turns a PDF into cleaned text like this:

```python
import re

import pypdf


def get_llm_text(pdf_file):
    reader = pypdf.PdfReader(pdf_file)
    text = "\n".join([page.extract_text() for page in reader.pages])

    # Remove page numbers
    text = re.sub(r"\n\s*\d+\s*\n", "\n", text)

    # Remove extra whitespace
    text = re.sub(r"\s+", " ", text)

    return text
```

Keep the two substitutions in this order. The page-number pattern matches digits between newlines, and the whitespace pass replaces those newlines with spaces.

For extraction itself, replace `pypdf` with the library that Anthropic's example uses in the target language:

| Target language | PDF text extraction library |
| --- | --- |
| TypeScript | `pdf-parse` |
| C# | `PdfPig` |
| Go | `github.com/ledongthuc/pdf` |
| Java | `org.apache.pdfbox:pdfbox` |
| PHP | `smalot/pdfparser` |
| Ruby | `pdf-reader` |
| Rust | `pdf-extract` |

*After the call.* Anthropic's summarization prompt asks Claude to place each part of the summary inside XML tags, for example `<parties involved>` and `</parties involved>`. Carry that instruction over, because the tags are what allow a post-processing step to pull out each part separately. The result is a set of structured summaries that share one pattern, and the structure can be adapted to whatever the production system needs, such as different headings for a different contract type.